The `anthropic-beta` header is required on the Claude Admin API's deprecated Create Tunnel Certificate endpoint (`POST /v1/organizations/tunnels/{tunnel_id}/certificates`), which registers a CA certificate for an MCP tunnel. Because the endpoint is in beta, each request must carry `mcp-tunnels-2026-05-19` in that header. The `anthropic-version` header, a string, is optional here. The endpoint will be removed after a migration window.

```
anthropic-beta: mcp-tunnels-2026-05-19
```